Creating flashcards and checking on the status of that generation are the two actions that the tool names `generate-flashcards` and `get-flashcards-generation-status` refer to. Both tools belong to Quizlet, the plugin in the Claude marketplace that builds a flashcard set on any topic the user asks for. Together they make up the full tool list on the Quizlet listing.